**Q: My Claude Managed Agents agent does web searches, and I manage it with the Anthropic Terraform provider. How can I tell it roughly where the user is so results are localized?**

Set `user_location` on the web search tool. In the `anthropic_beta_agent` resource, it lives at `tools.agent_toolset_20260401.configs.web_search.user_location` and supplies an approximate user location for localizing search results. All four of its fields are optional strings:

- `city` is the city name.
- `country` is a two-letter ISO 3166-1 country code, written in uppercase.
- `region` is the region or state name.
- `timezone` is an IANA timezone identifier, such as "America/Los_Angeles".

Inside the `web_search` config, the attribute looks like this:

```terraform
user_location = {
  city     = "Los Angeles"
  country  = "US"
  region   = "California"
  timezone = "America/Los_Angeles"
}
```